**Q: The server sends heartbeats on my Claude Managed Agents (beta) event stream, so it must be holding my place if I disconnect for a few seconds, right?**

It isn't. The periodic heartbeats on `GET /v1/sessions/{id}/events/stream` keep an open Server-Sent Events (SSE) connection alive, and they do nothing for a closed one. The stream has no replay. Once the connection drops, whether from an httpx read timeout or a network blip, the replacement stream carries only events emitted after you reconnect. Whatever the session emitted between the disconnect and the reconnect never appears on it, and your client's view has a hole there. To read those events, fetch the session's history from `GET /v1/sessions/{id}/events`, which is a paginated list.